**Q: We expect bursts of Zoom traffic and want to add servers automatically. What should we watch out for on the webhook endpoint and the queue workers?**

The Zoom plugin's distributed meeting fallback reference (anthropics/knowledge-work-plugins) gives one recommendation for each side. Keep webhook ingress, the service that receives Zoom's webhook requests, stateless, so that horizontal autoscaling is safe behind L4/L7 load balancers. In its example, ingress verifies the signature, publishes the event to a queue and then acknowledges, while projection workers update the meeting state store.

On the worker side, apply concurrency limits to queue consumers to protect downstream Zoom API quotas. The reference's meeting-creation worker, `runCreateWorker`, has a `concurrency` parameter that defaults to 8 and sets how many jobs it receives per batch.